The cloud account for a customer-owned storage bucket on Amazon S3 should, by Anthropic's recommendation, be a dedicated one. It has two traits: this bucket is the only one it holds, and no other Anthropic organization has used it for customer-owned storage. This is a recommendation, and you can also use an account that holds other buckets. Customer-owned storage is the Enterprise Frontier Safeguards (beta) feature that keeps a workspace's Sealed Safety Data in your bucket.